**Design first or code first: two paths between Claude Design and Claude Code**

Anthropic describes two ways of moving between Claude Design, where designs are created, and Claude Code, where they become software. Anthropic says that moving between the two while keeping work synced has become easier.

**Starting from the design.** This command pulls in the user's design system, the set of existing components the work should be built from:

```
/design-sync
```

After that, everything built in Claude Design starts from those components. Once a design is ready to become software, the user hands it off to Claude Code. Claude Code continues from the existing work and does not start over from a screenshot.

**Starting from the code.** A person who prefers to begin in Claude Code can ask for a design from the session, on desktop or in the terminal. A command is also available to create, edit, and sync design projects:

```
/design
```

From Claude Code, the user can import a design into the codebase, turn code into a live prototype, or let Claude carry a project all the way through.

**How the commands differ.** `/design-sync` concerns the design system and sets the components that new work begins with. `/design` concerns design projects themselves.

**One user's account.** Alex Lieberman, cofounder of Morning Brew and Tenex, said that Claude Design is the first place he goes when working on design directions for Tenex's site, new brand assets, or presentations. Of the link to code, he said: "And then the hand-off between Claude Design and Claude Code makes the process of prototype to production seamless."